A freelance developer with one spare server wants the simplest starting point for running agent sessions on it, and asks what the containers would really isolate.

The baseline is the `docker/` demo for Claude Managed Agents, in `managed-agents/self-hosted-sandboxes` of Anthropic's `claude-quickstarts` repository. It uses only the `ant` command-line tool:

```
ant beta:worker poll   # on the host
ant beta:worker run    # in each Docker container
```

The host polls a self-hosted environment, which is a work queue, and each claimed session gets a container. A single credential, the environment key, is used everywhere, including inside the containers. An agent can read its container's environment, so in this variant the containers protect the host, but they do not protect sessions from each other. The `docker-memory/` and `openshell/` demos differ here: they use per-session tokens and keep the environment key out of the sandbox.